Employees at Mateo's insurance brokerage already log in to everything with their Okta accounts. He is deploying Claude Desktop on 3P with Amazon Bedrock through IAM Identity Center and would prefer that people keep using the company login they know.

He can federate IAM Identity Center to his identity provider, which is an optional step. Microsoft Entra ID, Okta, or another SAML identity provider can be configured as the identity source for IAM Identity Center, and users then sign in with their existing corporate credentials. The per-device steps for Claude Desktop on 3P stay the same. AWS covers the configuration in [Connect to an external identity provider](https://docs.aws.amazon.com/singlesignon/latest/userguide/manage-your-identity-source-idp.html).